Kwame's agent compares supplier prices across dozens of websites, but its key for the purchasing system should only ever travel to that system's host. He wants to know what decides where the key can go.

For an `environment_variable` vault credential (a secret substituted into the agent's outbound requests), the required `networking` object decides. It is set on the Claude API's beta endpoint `POST /v1/vaults/{vault_id}/credentials` and has two types. With `"unrestricted"`, the secret is substituted on any host that the session's Environment network policy permits egress to, which makes that policy the only boundary on where the secret can reach. With `"limited"`, it is substituted only on requests to the hosts listed in `allowed_hosts`.

Because Kwame's Environment lets traffic out to many sites, he puts the narrower option inside `auth`:

```json
"networking": {
  "type": "limited",
  "allowed_hosts": ["api.example.com"]
}
```